**Q: Nervous about pointing `/review-commerce-agent` at production code. Will it rewrite our whole agent to match Anthropic's design?**

The choice of what to convert stays with you. `/review-commerce-agent` belongs to the Claude Code plugin for Claude for commerce, Anthropic's open-source blueprint for shopping and merchant agents, and it is meant for a commerce agent that you already run.

The command maps your agent and compares it with the reference, which the plugin reads from the cloned blueprint repository. Your team then picks the parts to change, and the command converts those parts. If the comparison turns up several differences and you want to adopt only one, pick that one.